**Producing many simulations without fine-tuning**

Generating a large volume of job simulations every week is harder if every new simulation demands extensive fine-tuning of a model, and that was the requirement of other AI solutions one recruiting company evaluated. Claude, in a version the Anthropic case study leaves unnamed, performed better right away by that study's account. This was one of two key reasons the company, Skillfully, chose Claude, and it now produces its weekly simulations with no complex model fine-tuning.